**Q: Our IDE knows where a Claude Code plugin lives on disk, and the path changes from time to time. Can a marketplace ask a program for the location instead of hard-coding it?**

Yes, with a `command` source. Claude Code 2.1.229 (August 12, 2026) added this source type to plugin marketplaces. A local command, such as an IDE, prints the plugin directory. Claude Code re-resolves that directory each session and applies it without a restart, which suits a path that moves.

There is also an option for working from the directory itself:

```
mode: "link"
```

With that mode set, Claude Code uses the printed directory in place.